**Q: Where does the "comment" on a Security posture attestation come from? Is it generated by the system?**

A person writes it. When someone attests to a security control, the Security posture page in claude.ai can ask a question, and the written answer saved with the attestation is the comment. Anthropic stores it alongside the attestation's fields, such as its value and the time it was made.

Not every organization gets this step. If your organization cannot save comments, the page displays no comment box and asks for no answer during attestation. Some data-handling settings can have that effect, for example those of a HIPAA-ready Enterprise plan.